**Before deleting a Claude Tag domain entry, what should I review to predict whether Claude can still reach the host?**

Review three things, because together they decide the outcome after the deletion. First come the remaining domain entries, the other allow and block rules that might match the host. Second are the credentials, since a request that a credential matches needs no domain entry, and listing a Bundle's entries doesn't show hosts that credentials allow. Third is the environment, the sandbox that Claude works in, which has its own network access setting. Claude may end up with more access than it had, as the environment might allow requests that the deleted entry refused. The Claude Tag API is a beta for Claude Enterprise organizations only.